The skill-development skill in Anthropic's plugin-dev toolkit sets out a best practice for large reference files in Claude Code plugin skills. Reference files are the documentation kept in a skill's `references/` directory and loaded into context as needed. If those files are large, meaning more than 10k words, the skill recommends including grep search patterns for them in `SKILL.md`, the skill's required main file.